**How the API treats `tool_changes` when the block comes back**

`tool_changes`, the compaction block field that records tool changes from summarized `role: "system"` messages, takes effect when you return the block unmodified. The Claude API then applies the recorded changes on each request that includes the block, and those requests carry the `inline-tools-2026-09-15` beta header. A block without the field is still accepted, but nothing is applied, so you state the tool changes again. Compaction with preserved thinking is in beta (`compact-2026-09-04`) on models including `claude-fable-5-2` and `claude-sonnet-5-5`.